# Worked example: three bundle credentials and one rule

An administrator runs Claude Code's self-hosted Agent Proxy, which forwards sessions' requests from inside the company network and can add saved credentials to them. She opens **Organization settings > Claude Tag** (https://claude.ai/admin-settings/claude-tag) and saves three credentials in a bundle. Anthropic stores all three, but the proxy receives something different for each.

**A bearer token for a build service.** This is a static secret, in the same class as a password or an AWS secret access key. When a session's request needs it, the token itself goes to the proxy.

**A Google Cloud service account key.** The key never goes to the proxy. It remains with Anthropic, and the proxy gets only a token made from it. The provider decides how long that token lasts. A private key saved in organization settings is handled the same way.

**An OAuth sign-in to an issue tracker.** Because the organization signed in to the service with OAuth as a bundle credential, the proxy gets the service's access token.

The bundle also has a rule that blocks requests by comparing a header's value. Later, a colleague redacts that same header so that its value stays out of *checks*, the request descriptions that the proxy sends to Anthropic before forwarding. From then on the rule stops matching, because a Claude Tag bundle rule that blocks by comparing a value doesn't match when the value is redacted. The two administrators have to choose between redacting that header and having the rule block on its value.